**Q: Building a Rust CLI that lets Claude call a few functions. What handles the back-and-forth of tool calls and results for me?**

Your own code handles it. The tool runner, the beta helper that executes tools and manages the request/response cycle automatically, is not part of the Claude Rust SDK. It is available in the Python, TypeScript, C#, Go, Java, PHP and Ruby SDKs.

A Rust application uses the manual loop instead. That means taking on the work the runner does elsewhere: checking Claude's message for a tool use request, running the requested tool, sending the result back to Claude, keeping track of conversation state, and repeating until Claude returns a message without a tool use.